An empty dictionary is false in Python, and that matters for an MCP server that receives files as a Claude connector. A call that supports uploads declares `"upload"` with the value `{}` in its settings for the experimental `io.modelcontextprotocol/files` extension. A plain truth test such as `if declared.get("upload")` would therefore conclude that uploads aren't supported even when they are. With the call's settings stored in `declared`, check for a dictionary instead:

```python
isinstance(declared.get("upload"), dict)
```